# Worked example: reading a tunnel list from the Admin API

An administrator maintains an existing script that inventories the organization's MCP tunnels through the Anthropic Admin API. The script calls List Tunnels, a deprecated endpoint that will be removed after a migration window; a new integration would use `/v1/tunnels` on the Claude API instead. The request is a plain GET with three headers:

```bash
curl https://api.anthropic.com/v1/organizations/tunnels \
    -H 'anthropic-version: 2026-10-21' \
    -H 'anthropic-beta: mcp-tunnels-2026-05-19' \
    -H "Authorization: Bearer $ANTHROPIC_API_KEY"
```

A 200 response has this shape, shown with sample values:

```json
{
  "data": [
    {
      "id": "tnl_01Hx9Kp2RtQvMn3sWbYdLcF8",
      "archived_at": "2024-11-01T23:59:27.427722Z",
      "created_at": "2024-10-30T23:58:27.427722Z",
      "display_name": "Production",
      "domain": "a1b2c3d4.tunnel.anthropic.com",
      "type": "tunnel",
      "workspace_id": "wrkspc_01AbCdEfGhJkLmNpQrStUvWx"
    }
  ],
  "next_page": "page_MjAyNS0wNS0xNFQwMDowMDowMFo="
}
```

The script walks `data`, the array of `BetaOrganizationTunnel` objects. For the sample entry it can record the `id` `tnl_01Hx9Kp2RtQvMn3sWbYdLcF8`, the `display_name` `Production` and the `domain` `a1b2c3d4.tunnel.anthropic.com`. The remaining fields are `type`, whose value is `"tunnel"`, the `created_at` and `archived_at` timestamps, and `workspace_id`.

Next the script checks `next_page`. Here it is a string, so more results exist. The first call had no `page` parameter, which is how the first page is fetched; the second call sends this opaque cursor as `page`. The inventory is complete when a response returns `next_page` as `null`.

To report on this tunnel's Workspace alone, the administrator adds `workspace_id=wrkspc_01AbCdEfGhJkLmNpQrStUvWx` to the query string.